**Q: When I pick a different model in the road trip planner's header, is the dropdown just showing whatever I clicked?**

No. In the road trip planner quickstart (`anthropics/claude-quickstarts`), the model picker in the header displays `session.agent.model` from the Managed Agents API response, never client state. The quickstart's CLAUDE.md explains that an override must be visible as the resolved snapshot, or the demo proves nothing.

The choice is also validated on the server. The `model` override is checked against the list in `src/lib/models.ts`, and the picker draws on that same list, so the options offered in the header and the values the server checks come from one place.